**Overriding the SDK's own headers in any casing**

HTTP treats header names as case-insensitive, and since version 1 the Anthropic Python SDK does too when merging headers. An app that supplies `USER-AGENT: my-app/1.0` gets exactly that header, whereas `0.x` also sent the built-in `User-Agent: Anthropic/Python ...` line. The replacement rule covers SDK-set headers as well as custom ones, and it applies to entries in `default_headers`, `extra_headers`, `with_options(default_headers=...)` and `ANTHROPIC_CUSTOM_HEADERS`.

```python
from anthropic import Anthropic

client = Anthropic(default_headers={"USER-AGENT": "my-app/1.0"})
```